Checking the account, consulting documented answers and leaving a written rationale are the three habits that keep the support agent in Anthropic's agent-sdk-workshop customer-support breakout from issuing an unwarranted refund. Each comes from a line of prompt text: "Look up the customer — their plan tier and history affect what you can offer", "Search the knowledge base — most questions have a documented answer", and "If it requires account changes, refunds, or engineering work, add a note explaining your reasoning". All three appear in the breakout's starting `SYSTEM_PROMPT`, found in `config.py`.